**Three ways to cope with uncertain thinking-mismatch errors**

An application on Claude Sonnet 5.5, Claude Haiku 5.5, Claude Opus 5.5 or Claude Fable 5.1 can't predict by default whether a stale `thinking` block will cause a 400. It can keep its history append-only, so nothing already sent changes. It can be written to survive both results, an error and a normal response. Or it can opt in to enforcement of the Claude API's preserved-thinking check, which a request does by setting `prefix_mismatch_behavior`.